# Before and after: editing an Agent Skill so that it ages well

Two kinds of wording cause trouble in the `SKILL.md` file that holds an Agent Skill's instructions for Claude: sentences tied to the calendar, and several names for one thing. Each edit below removes one of them.

## Edit 1: remove the date condition

Before:

```markdown
If you're doing this before August 2025, use the old API.
After August 2025, use the new API.
```

This instruction is time-sensitive and will become wrong. A Skill should leave out information that will go out of date. The rewrite states what to do now and moves the history aside.

After:

```markdown
## Current method

Use the v2 API endpoint: `api.example.com/v2/messages`

## Old patterns

<details>
<summary>Legacy v1 API (deprecated 2025-08)</summary>

The v1 API used: `api.example.com/v1/messages`

This endpoint is no longer supported.
</details>
```

The date survives only as a label on deprecated material. "Old patterns" supplies historical context, and the main content stays uncluttered.

## Edit 2: settle on one term per concept

Before:

```markdown
Pull each box from the form. Get the value of every control.
```

After:

```markdown
Extract each field from the form. Extract the value of every field.
```

Consistent vocabulary helps Claude parse and follow instructions, so an author picks a term and keeps it through the whole Skill:

| Keep | Do not mix in |
|---|---|
| API endpoint | URL, API route, path |
| field | box, element, control |
| extract | pull, get, retrieve |